Priya manages desktops at a logistics firm that runs Claude Desktop on third-party (3P). A developer tells her that a plugin changed overnight in his Code sessions, although nobody clicked anything. She worries that the company's own plugin catalog, which she fixed at a tested version, has moved as well.

What the developer saw is automatic plugin updating. From Claude Desktop 7.37095.0 onward, Claude Code updates plugins in local Code sessions without asking the user and without telling them, provided the plugin's marketplace has auto-update on. A marketplace is the catalog that a plugin is installed from.

Her own catalog is a different case. Claude Code doesn't update the marketplaces listed in `allowedPluginMarketplaces`, the key through which an organization provisions marketplaces. Because Priya pinned the company marketplace there, it stays at her pin. She should look at which other marketplace supplied the changed plugin.